**What the Compliance API carries**

The Compliance API is the content-carrying record for Claude. It carries three kinds of data: activity feed events, chat data and file content. Because it holds content and not only events, it can answer "what was said" and "what was shared" in addition to "who logged in when." Whether the Compliance API meets a specific legal or regulatory requirement is a decision for the organization's own legal and compliance owners.